A founder may ask to close out while a Managed Agents session is still `running`. Claude does not decide alone in that case: it reports the running session and offers a choice through AskUserQuestion, either waiting or wrapping up the work completed so far. A founder may also ask before launching anything, and then only the plan gets wrapped, marked with the status "○ Planned". Both rules are part of the `wrap-up` skill in the GitHub repository anthropics/launch-your-agent.